# Worked example: blocking two connectors for a Claude Enterprise organization

An administrator at a Claude Enterprise organization wants members to stop asking for two connectors from the connector directory. She uses the Set Connector Request Block endpoint, `POST /v1/organizations/connector_request_blocks/{directory_connector_id}`, with an Admin API key that has the `write:connector_requests` scope and the header `anthropic-beta: ce-connectors-2026-09-16`. The endpoint is in the beta Connectors API, which only Claude Enterprise organizations can use. Claude Platform (Claude Console) organizations and organizations with HIPAA readiness enabled are excluded.

**First connector: four members are waiting on it.** She does not check the `status` of its Connector Request, because the block is set whatever that status is. The call returns `200`. All four members are denied, as the Deny Connector Request endpoint would have denied them, and no member can ask for the connector now.

The response body is a `BetaConnectorRequestBlock`. Its `type` is `"connector_request_block"`, and it has a `created_at` timestamp. She confirms the target by reading `directory_connector`, which holds `id`, `name`, `description`, `url`, `directory_url` and a `type` of `"directory_connector"`.

**An accidental second run.** She sends the same call again by mistake. The endpoint finds the block already present, leaves it as it is and returns it.

**Second connector: the organization has enabled it.** She sets a block on this one as well. Because the connector is enabled, the block takes effect once the connector is removed, so she adds the removal to her task list.